Beatriz, a pathology researcher, has an AI working through a large batch of sample descriptions. The routine ones come out fine, but on borderline samples the output is confidently off, and she is unsure where to spend her limited review time.

"You calibrating the system", one of five roles in Claude Academy's AI Fluency for Scientists (beta) course, fits her case. The AI does the whole workflow, but it doesn't know what good looks like on the hard cases. The scientist reviews those hardest cases and explains what the AI got wrong. Beatriz would pull out the borderline samples, go through them herself, and spell out each error. She remains accountable for the full batch, as she would in any of the five roles.